A student described a Wolfram Alpha lookup to Claude in her first API project and expected a computed answer. The response contained only a request to use the lookup, and nothing was sent to Wolfram Alpha. In the Claude Cookbook recipe "Using the Wolfram Alpha LLM API as a tool with Claude" (April 3, 2024), the application code runs the tool and Claude does not. Claude supplies the tool's name and input, and a small Python dispatcher does the work:

```python
def process_tool_call(tool_name, tool_input):
    if tool_name == "wolfram_alpha":
        return wolfram_alpha_query(tool_input["search_query"])
```

`process_tool_call` checks that the requested tool is `wolfram_alpha`, reads the `search_query` value from the input, and hands it to `wolfram_alpha_query`, the recipe's function that sends the HTTP request to the Wolfram Alpha LLM API. Her program then sends the returned text back to Claude in a follow-up request.